**Is a plain Messages call covered under ZDR and HIPAA? What about the big context window?**

Yes on both counts. On the Claude API, standard calls to the Messages API (`/v1/messages`) are eligible for zero data retention (ZDR), in both its Legacy ZDR form and its Enterprise Frontier Safeguards (EFS ZDR, in beta) form, and they are eligible for HIPAA readiness too. The 1M token context window has the same status, and so does fine-grained tool streaming. Both run through `/v1/messages`. Other features that you add to a request have their own eligibility, so check each one separately: the code execution tool, for example, qualifies for neither arrangement.